Two services at a travel booking company call the Claude API. One drafts itineraries for a corporate client that wants to pay for that usage from its own Claude organization. The other writes internal marketing copy at the company's expense. An engineer wonders whether the shared HTTP client must now attach a new header to both kinds of traffic.

It doesn't have to. Charging the client uses Linked billing, a beta feature of Claude Platform OAuth in which the `billing_policy` request field marks who pays. The beta header `user-profiles-billing-2026-10-01` is needed only on requests that include `billing_policy`.

The itinerary service sends that field, so it adds the header as well. The marketing service leaves `billing_policy` out, which means it can keep running without this header.